Writing a deployment template for research jobs, Ingrid wants to let a session live for two weeks and needs to know how large each timeout can be. She is configuring the Claude Code self-hosted runner, which executes cloud sessions on her institute's hosts (public beta on Team and Enterprise plans).

Most of the runner's duration flags have a maximum, chosen to stay inside the runtime's 32-bit timer ceiling of roughly 24.85 days. Flags ending in `-min`, such as `--kill-session-after-min`, stop at 10080 minutes, which is 7 days. `--drain-grace-sec` tops out at 604800 seconds, 7 days as well, and `--drain-wait-sec` at 86400 seconds, or 24 hours. Two flags have no cap: `--session-stop-grace-sec` and `--post-session-hook-timeout-sec`.

Two weeks is 20160 minutes, which would fail startup with an error. The largest value the flag accepts is:

```bash
--kill-session-after-min 10080
```